**My agent loop with the advisor tool exited on `max_tokens`, with half a response sitting in the history. What now?**

A `max_tokens` stop in a Messages API loop that uses the beta advisor tool (where an executor model can consult a stronger advisor model) needs handling from your code. The general fix has two steps: remove the truncated assistant turn from `messages`, then retry the request with a larger `max_tokens`.

There is a second option when the cut-off turn has no `tool_use` block in it. In that case you may leave the turn in the history and add a new user message to continue the response.

Don't send the request again with the truncated assistant turn as the final message. That is a prefill, and Claude 4.6 and later models reject it.